Tomás maintains an open-source mapping library and has started a deep review of a contributor's pull request. He'd like to write release notes meanwhile and then close his laptop.

The first part is fine. Ultrareview in Claude Code (`/code-review ultra`, a research preview) typically needs 5 to 15 minutes and runs as a background task, so he can keep working in the session or start other commands. Closing up depends on a choice made at launch. If he selected **Run and post the findings to the PR as me**, available for `github.com` pull requests on Claude Code v2.1.227 or later, the session has to stay open until the review finishes. Should the session end first, Claude Code posts nothing to the pull request, even if he resumes the conversation later.

```text
/code-review ultra 1234 --post
```